Staff at a regional newspaper chain are on a seat-based Claude Enterprise plan, and a developer there is pricing an internal headline-testing tool. She pulls the organization's cost and usage reports hoping to calculate per-token rates, and the totals look much smaller than the activity she knows about.

On seat-based Claude Enterprise plans, both endpoints of the Usage and Cost Analytics API, `GET /v1/organizations/analytics/cost` and `GET /v1/organizations/analytics/usage`, reflect usage credits only. Dividing cost by usage may therefore not yield the rates she needs. Anthropic's Pricing page is the first place to get rates; the division is a fallback for when that page cannot be fetched. If neither works, she asks someone who has the current rates. A price recalled from memory is no substitute.